**Questions and Answers: How Agents Work with Datadog's Temper**

*What is Temper?*
Temper is Datadog's attempt at a "universal machine tool" for agentic systems. Agents give it specifications, and its kernel verifies each one and deploys the system it describes.

*What does an agent hand to Temper?*
It hands over a precise description and not arbitrary code, according to Sesh Nalla, VP of engineering at Datadog. He says this makes the application's state machine, its states and transitions, explicit.

*Does the language model compile the result?*
No. Nalla places the compilation step outside the LLM and compares it to handing Rust code to the Rust compiler. The Datadog team's general recommendation matches: have agents emit specs for control logic and proof carrying for arbitrary code, keep compilation and proof out of the LLM, and pass the spec to a deterministic kernel so the verified artifact and the running artifact are the same.

*How does behavior change later?*
Nalla explains that Temper's transition table is data, not control flow buried in service methods. Agents can therefore change it dynamically, with safety, and hot-reload it without going through CI (continuous integration).

*Where does Datadog use Temper?*
Temper has three roles in the dark factory for Helix, Datadog's Kafka-comparable streaming service; a dark factory is a process in which agents keep working without humans present. As the agent control plane, it handles sessions, roles, work queues and lifecycle for managed agents. As the tool-builder layer, it lets agents bridge Git, CI, deployment and similar SDLC tooling with small Temper apps. As the Helix control API, it forms the lifecycle surface around the data plane that exercises the workload.